To check the extensions on a server certificate that you issued for a Claude Enterprise MCP tunnel, start with the `SubjectKeyIdentifier` of your certificate authority (CA). The same value has to appear in the server certificate's `AuthorityKeyIdentifier`, which can't be missing. Then look for `serverAuth`. That value is required only if the certificate carries an `ExtendedKeyUsage` extension.